Tier 1 Model Context Protocol (MCP) SDKs should emit a runtime warning when a deprecated feature is exercised, once the revision deprecating it is released as Current. The warning uses the language's idiomatic mechanism, for example `DeprecationWarning` in Python, `process.emitWarning` in Node.js, or a configurable logger. A Tier 1 SDK that consistently fails to surface a Deprecated feature is subject to tier relegation.